A developer at a language-tutoring company is writing a C++ class that listens for Zoom events in a Windows desktop app. She typed one callback from memory, and the build now stops with a complaint about conversions.

The Virtual Method Implementation Guide, part of the partner-built Zoom plugin in the anthropics/knowledge-work-plugins repository, explains this error for the Zoom Windows Meeting SDK. "No suitable user-defined conversion" means that the method's signature does not exactly match the SDK interface, for instance through a wrong parameter type or a missing `const`.

The fix is to open the SDK header file and copy the signature exactly. Four things have to agree: the `const` qualifiers, pointer versus reference (`*` versus `&`), the parameter order and the return type. The guide notes that parameter names may differ from the header, while types and order must match.